A developer building a travel-planning chat app in Python lets Claude call a flight lookup function several times before answering. Users stare at a blank screen until all the rounds finish, and the developer is about to rewrite the whole tool loop by hand to show text sooner.

That rewrite is unnecessary. The tool runner in the Claude API's Python SDK, a beta helper that manages the cycle of model turns and tool calls, supports streaming. Pass `stream=True` to `client.beta.messages.tool_runner(...)`. Each iteration of the runner then yields a stream for one turn, which the app consumes event by event. Calling `stream.get_final_message()` returns the accumulated message for that turn.

```python
# runner = client.beta.messages.tool_runner(...) called with stream=True
for stream in runner:
    for event in stream:
        print(event.type)
    message = stream.get_final_message()
```

The outer loop walks through turns, and the inner loop walks through the events of one turn.